**Where to read the input a remote tool expects**

Which arguments does a tool on a remote Model Context Protocol (MCP) server take? Its `input_schema` says, and the Claude API's MCP connector (beta) reports it beside the tool's `name` and `description`. For the `echo` tool on the server `example-mcp`, the schema is an object with one required string property:

```json
{
  "type": "object",
  "properties": { "text": { "type": "string" } },
  "required": ["text"]
}
```

With the `mcp-client-2026-09-15` or `mcp-client-2026-11-21` header, these entries fill the `tools` array of a block that identifies its server in `mcp_server_name` and whose `type` is `mcp_tool_listing`.